**Subagent tool call got denied under `auto`. Nothing on the session stream. Where did it go?**

Look at the subagent's own thread. In Claude Managed Agents (beta), when the server denies a subagent's tool call under the `auto` permission policy, it cross-posts nothing to the primary thread, the session-level event stream. The event and the error tool result appear only on that subagent's thread stream, at `/v1/sessions/{session_id}/threads/{thread_id}/stream`. The subagent keeps running after the denial. A thread's stream doesn't replay earlier events, so list the thread's history to find a past denial. In Python:

```python
for event in client.beta.sessions.threads.events.list(
    thread.id,
    session_id=session.id,
):
    print(f"[{event.type}] {event.processed_at}")
```